# Design note: denied writes and placeholder files in Claude Code's Bash sandbox

Claude Code's Bash sandbox allows Claude's shell commands to write in a set of writable folders and refuses writes to protected paths, of which `.git/config` is one. A command that writes outside those folders, or to a protected path, can fail with `Read-only file system`, `Device or resource busy`, or `Operation not permitted`.

**The path decides the remedy.** The error text alone doesn't tell you what to do, so identify the path that the command tried to write.

| Target of the write | Remedy |
| :- | :- |
| A hidden credential folder, such as `~/.aws` | Run the command outside Claude Code |
| Some other folder outside the writable folders | Add it to `sandbox.filesystem.allowWrite`; on Linux and WSL2, make sure the folder exists |
| A protected path | Edit the file outside Claude Code |

The last row explains `could not lock config file .git/config`. Since `git config` and `git remote add` write to that protected file, you run them in a terminal outside Claude Code.

**Placeholders on Linux and WSL2.** While a sandboxed command runs, 0-byte read-only files can show up at denied paths where nothing existed before, such as a protected path. These placeholders are also called sandbox mask files. One can outlast the command, for instance when the session is moved to the background while a sandboxed background command is still going. As long as a leftover stays, creating a file or folder under that name can fail, including in later sessions. Cleanup starts with `claude doctor`, run in the folder where the session started, and continues with removing the leftover mask files.